Pointing the toml migration's parity harness at a local clone takes two values in the Claude Code Migration Kit. One identifies the Python source checkout and the other identifies the built TypeScript dist:

```
TOML_SRC      -> Python source checkout
TOML_TS_DIST  -> built TypeScript dist
```

The harness they configure consists of two files, `py_side.py` and `node_side.mjs`. Both are part of run1-toml, the artifacts preserved from the kit's first dogfood run on toml 0.10.2 and kept as a record rather than as runnable demos.